**How to prepare a Contentful environment for AI clients with the Contentful Remote MCP App**

The Contentful Remote MCP App is described on the Claude marketplace listing for the Contentful MCP plugin. It controls which Contentful tools, meaning named content operations, are exposed to AI clients. The steps below follow the requirement and the three features that the listing names.

1. **Install the app in the environment.** The Remote MCP server cannot be used within a Contentful environment until the Remote MCP App has been installed in that environment.

2. **Use the Admin Dashboard.** The listing describes it as a simple, purpose-built UI for space administrators. Tool permissions are reviewed and updated there without touching code.

3. **Decide the scope for the environment.** The feature called Per-Space MCP Permissions configures which tools are exposed to AI clients on an environment-by-environment basis. Its stated purpose is to scope access to only what each team or workflow needs, so start from the question of who will work in this environment and what their tasks require.

4. **Switch individual tools on or off.** Granular Tool Control works at the level of the single tool. An administrator can restrict AI clients to read-only content queries, or enable write operations for agentic content pipelines.

For a second environment, begin again at step 1, because the installation requirement and the tool permissions both apply at the environment level.